An online electronics store wants a single merchandising agent that can audit thousands of listings in the background, pass one-off jobs to a copywriter and a pricing analyst, and ask another model for guidance. The developer assumed this meant three separate agents.

One `multiagent` block in Claude Managed Agents (beta) holds all three abilities. `workflows` covers background programs that run many agents, `subagents` covers direct delegation, and `advisor` names a model that the agent consults:

```json
{
  "multiagent": {
    "type": "multiagent_20261001",
    "workflows": {
      "type": "enabled",
      "predefined_agents": [{ "type": "agent", "id": "agent_01Lm4cV8yQ2tNs7XbKdR5h" }]
    },
    "subagents": {
      "type": "enabled",
      "predefined_agents": [
        { "type": "agent", "id": "agent_01J8XkN5uT3vHpLqRfWdY2" },
        { "type": "agent", "id": "agent_01HqR2k7vXbZ9mNpL3wYcT" }
      ]
    },
    "advisor": { "type": "enabled", "model": "claude-opus-5-6" }
  }
}
```

Here a workflow may use one existing agent, the listing auditor, while the copywriter and analyst are the two subagents. The `multiagent_20261001` type and advisor models are not available on Amazon Bedrock.